**I'm using py-spiffe to get a token for the Claude API. How does it find the agent, and is the audience just a plain string?**

`JwtSource()` connects to the SPIRE Agent socket given by `SPIFFE_ENDPOINT_SOCKET`. The `audience` argument of `fetch_svid` is a set of strings, so wrap the URL in braces:

```python
from spiffe import JwtSource

AUDIENCE = "https://api.anthropic.com"

jwt_source = JwtSource()


def fetch_jwt_svid() -> str:
    svid = jwt_source.fetch_svid(audience={AUDIENCE})
    return svid.token
```

The function returns `svid.token`, the JWT-SVID (signed SPIFFE identity token) as a string. It serves as the token provider for Workload Identity Federation in the Anthropic Python SDK, where you pass it as `identity_token_provider` to `WorkloadIdentityCredentials`.